An educator who wants a systematic way to examine AI's effect on a discipline, and to put a personal position into words, can do it by talking the matter through with Claude. Claude Academy suggests 10 minutes for this activity but treats the timing only as a reference, since a meaningful conversation is the aim. The activity appears in the lesson "AI's impact and your discipline" under the title "Exploring AI's Impact on Your Curriculum".